**What do I fill in to add Salesforce's MCP server for Claude Desktop in the Enterprise Admin Console?**

At claude.ai, open **Organization settings**, then the **Connectors** page under **Desktop 3P**. Under **Managed MCP servers**, click **Add → Blank** and enter these values:

| Field | Value |
| - | - |
| **Name** | `salesforce` |
| **Transport** | **Streamable HTTP** |
| **URL** | `https://api.salesforce.com/platform/mcp/v1/platform/headless` |
| **OAuth** | **Bring your own client** |
| **Client ID** | Your Consumer Key |
| **Authorization server** | `["https://login.salesforce.com"]` |
| **Callback host** | `localhost` |

Finish with **Save changes**. The Consumer Key comes from the agent that your Salesforce admin registered for Claude Desktop in Salesforce's Headless Toolkit App. Keep the name exactly `salesforce`. A sandbox org uses a different URL and its own login URL.